"This token endpoint is already connected. Manage it from the Authorization servers section." appears in Claude Tag's **Connect an authorization server** dialog when a server with that token endpoint is already connected in one of the organization's bundles. **Federated agent access** allows each authorization server to be connected only once, and the dialog checks for this before it registers anything. To use the server in more channels, apply the bundle that holds it in more places.